A solutions engineer preparing a demo would like his test collection to hold more than filings, perhaps some slides and a Word document. The knowledge-wiki quickstart in anthropics/claude-quickstarts has two optional scripts that run after `fetch_data_room.py`, the script that downloads the filings:

```bash
python3 fetch_real_deck.py
python3 make_analyst_docx.py
```

The first fetches 6 slides of a real board deck, about 1 MB. The second regenerates the Word note that already ships in `example_data/`. Later, the notebook's normalize step adds two synthetic files to the corpus, plus the deck if it was fetched. If he skips `fetch_real_deck.py`, that step still adds the two synthetic files and leaves the slides out.